"Fix the Question", as the Parameter Fixation Strategy reference in Anthropic's bio-research plugin presents it, keeps the biological phenomenon constant while the system and tool are free to change. The reference recommends it for a scientist who cares deeply about a phenomenon, and says it enables testing across systems and using the best tool for each. The sample statement is: "I want to understand phase separation; I'll study it wherever it's clearest".